**Q: Could someone show a full Python example that gives Claude Haiku 4.5 a thinking budget and prints the reasoning separately from the answer?**

This uses extended thinking, the legacy fixed-budget mode, through the Messages API and the Python SDK. The response's `content` is a list of blocks, so branch on each block's `type`: `"thinking"` blocks hold the reasoning in `block.thinking`, and `"text"` blocks hold the answer in `block.text`.

```python
client = anthropic.Anthropic()

prompt = "What does a $120 jacket cost at 25% off?"

response = client.messages.create(
    model="claude-haiku-4-5",
    max_tokens=16000,
    thinking={"type": "enabled", "budget_tokens": 10000},
    messages=[{"role": "user", "content": prompt}],
)

for block in response.content:
    match block.type:
        case "thinking":
            print(f"Thinking: {block.thinking}\n")
        case "text":
            print(f"Answer: {block.text}")
```

The 10,000-token budget is valid because it is at least 1,024 and below `max_tokens`. Claude 4.7 and later models reject this `thinking` setting with a 400 error.